**Q: Delegation just means handing the job to the AI, right? Same approach for slides, quizzes, everything?**

Not in Claude Academy's AI Fluency for Educators course. Delegation is one of the four parts of the 4D framework, alongside Description, Discernment and Diligence. When you create teaching materials, it means understanding what materials you need and why you need them. That judgment draws on your problem awareness and your platform understanding.

A single approach won't serve every case either. One of Lesson 4's key takeaways is that different materials require different delegation strategies. A lecture slide deck, a study guide, an in-class exercise and a quiz are each set up differently in the lesson's exercise.